**Q: Python MCP client. How do I see which prompts the server has?**

Call `list_prompts()` on the client's session and return the `prompts` field of the result. A Model Context Protocol (MCP) client written in Python can wrap that in a short async method:

```python
async def list_prompts(self) -> list[types.Prompt]:
    result = await self.session().list_prompts()
    return result.prompts
```

Here `self.session()` gives the client's session, and the call is awaited. The session hands back a result object, so the method returns `result.prompts`, which is a list of `types.Prompt` values, and not the result itself. The method takes no arguments beyond `self`, because it asks for all of the prompts that the server has available.